The owner of a small candle business gets a stern letter citing statutes she has never heard of. Her triage memo rates the claim "weak", and she asks whether that means she is in the clear and the cited law is wrong.

It establishes neither. The memo came from the receive mode of `/ip-legal:cease-desist`, a skill in the ip-legal plugin of Anthropic's claude-for-legal repository. The skill does not decide merit definitively on an incoming cease-and-desist letter. Its rating (substantial, debatable, weak or frivolous) is a structured read for routing, and a formal merit opinion lives with counsel. The skill also does not validate the sender's cited law: it flags that law for the user and does not autonomously call a claim valid or invalid. In the memo, each citation carries an `[SME VERIFY: applicability / currency / jurisdiction]` tag. The skill's closing guardrail says an attorney evaluates before she responds, ignores, or commits.